A freelance consultant builds Claude agents for a bakery chain and for a bike-repair franchise, each with its own organization. She switches between the two all day and keeps a sticky note on her monitor: "check which account you're in before applying."

The Anthropic Terraform provider (beta) can make that check for her. Setting `organization_id` in the provider block pins a configuration to one organization. On every plan, the provider verifies that the credentials in use belong to that organization, and it refuses to proceed if they don't.

```hcl
variable "organization_id" {
  type = string
}

provider "anthropic" {
  organization_id = var.organization_id
}
```

She supplies the value through the shell variable `TF_VAR_organization_id`. When the bakery configuration is pinned to the bakery's ID, a plan run with the bike franchise's credentials stops there.